For creating things in Bloomreach from Claude, there are tools whose names begin with `create_`. Email campaigns are named in `create_email_campaign` and SMS campaigns in `create_sms_campaign`. Scenarios appear in `create_scenario`, and experiments in `create_discovery_experiment`. All four are on the tool list of Loomi Connect, a Bloomreach plugin in the Claude marketplace that writes Marketing campaigns and scenarios as drafts only.